A backend developer at a logistics company runs Managed Agents through Amazon Bedrock and wants to see which agent runs exist in her account. She has been copying session IDs into a spreadsheet whenever her code starts one, and the sheet is already out of date.

The List Sessions endpoint for Managed Agents on Amazon Bedrock replaces that spreadsheet. It is a beta endpoint called with a GET request, and the AWS region is part of the hostname:

```
GET https://bedrock.$AWS_REGION.amazonaws.com/anthropic/v1/sessions
```

She substitutes her region for `$AWS_REGION` and keeps the path `/anthropic/v1/sessions`. With no query parameters, results come back newest first, archived sessions are excluded, and a page holds up to 100 sessions. Adding `include_archived=true` brings archived sessions into the list as well.